**My metadata has more endpoints than the example**

*The sample split metadata for MCP tunnels shows authorization, token, and registration URLs. Ours also lists introspection, userinfo, revocation, and `jwks_uri`. How do I sort those?*

Ask who calls each one. Split metadata in Claude Enterprise means editing the authorization server's OAuth document so that each URL uses a hostname its caller can reach. Claude is the caller for revocation and userinfo, so both move to the tunnel hostname of the authorization server's route, such as `auth.abc123.tunnel.anthropic.com`. Your MCP server is the caller for `jwks_uri` and introspection. Leave those two on a hostname the MCP server can reach, because a tunnel hostname accepts connections only from Claude.